A university IT developer builds a departmental cost report and notices that it shows less for one cost code than the claude.ai spend page does. Many staff members label individual chats with that code without working inside a project.

The gap comes from what gets counted. In the Usage and Cost Analytics API's reports by project tag, a beta feature for Claude Enterprise organizations, only a project's own tags count. A project tag is a key and value, such as `cost_code` and `CC-4410`, set on a claude.ai project. Usage outside a project has no tag value, even if its chat or session has a tag, so grouping by `tags.claude_project[cost_code]` puts it under `null`.

The "spend by project or tag" page in claude.ai does include chat and session tags in its totals. For API totals of that kind, the developer has to include chat and session tags in the report separately.